Ground truth for an agent can exist before the agent is built. In accounts payable, for example, an invoice exception arrives, a person investigates, and the chosen resolution is saved in the same system, which makes every closed case a worked example. Freezing a copy of those records lets a few expert-written test cases grow into a representative sample with no redesign, whereas teams without one rely on operations staff to rebuild it manually. Alexander Bricken makes this case for finding the business's existing record-keeping process in Anthropic's December 14, 2026 article "Don't let infrastructure slow down your agent build."